**`migration.md` in the plugin-dev hook-development skill**

The file `plugins/plugin-dev/skills/hook-development/references/migration.md`, in the GitHub repository anthropics/claude-plugins-official, is a reference guide titled "Migrating from Basic to Advanced Hooks". It belongs to the hook-development skill, one of the skills in the plugin-dev toolkit for building Claude Code plugins. The guide shows how to convert basic command hooks, which run a shell command or script, into advanced prompt-based hooks, which give an LLM natural-language criteria to judge. Its stated aims are better maintainability and flexibility.